A collector address given as an IP address, with a scheme other than `https`, or with a port other than 443 does not meet the rules for an Anthropic OpenTelemetry destination. Neither does an address that carries a query string, a fragment, or a username and password, or one longer than 2,048 characters. The port can be omitted altogether, as in the example `https://gateway.example.com`. These rules govern the base URL of the collector's OTLP/HTTP endpoint, which the Anthropic Terraform provider takes as the `endpoint_url` argument of `anthropic_beta_telemetry_destination`.